**Migrating a V2 resume call to the supported API**

Code that moves from TypeScript Agent SDK 0.2.x to 0.3.142 loses `unstable_v2_resumeSession`, because that release removed the V2 session API. Continuing a stored conversation is still possible. Instead of building a resumed session object and calling `send()` on it, the program starts a new `query()` call with the follow-up as its prompt and names the earlier session among the options:

```typescript
const resumedQuery = query({
  prompt: "What number did I ask you to remember?",
  options: { model: "claude-opus-4-7", resume: sessionId }
});

for await (const msg of resumedQuery) {
  // handle messages from the resumed session
}
```

The option that carries the saved ID in this V1 call is `resume`.